**What `computer_toolset_20260801` brought, and what migration involved**

`computer_toolset_20260801` was the version under which the computer use tool exited beta on the Claude API on August 19, 2026. It needed no beta header and supported batch actions, meaning several actions in one turn. `zoom` was enabled by default, and per-member configuration went through `configs`. Earlier beta versions remained available. Upgrading an existing integration from `computer_20251124` changed both the request shape and the tool handling.